"If Claude's servers now hold the chat, where does it sit, and can we read it back next week?" asks a reviewer on a pull request for a wedding-seating planner. The change makes the app send only new messages.

The change uses message threads, a Messages API beta (header `message-threads-2026-08-12`). A thread's contents are the conversation, the system prompt and the tools. They are held in memory, encrypted under a server-managed key and never written to durable storage. Deletion comes no more than 1 hour after the thread's last use, so nothing remains next week, and the planner needs its own record.

Because the server holds those contents between requests, the reviewer should also note the feature's status: message threads are not eligible for zero data retention (ZDR). Adopting them does not affect the team's use of other ZDR-eligible features.